**Do I need Claude Code to use the scvi-tools skill, or can I add it to my own account in Claude.ai?**

You can add it in Claude.ai as an individual user, without Claude Code. The scvi-tools skill is the scVI-Tools skill bundle for deep learning-based single-cell analysis, and adding it takes three steps:

1. Download the ZIP file for the scvi-tools skill.
2. Open skills in Claude and select Add.
3. Choose the upload option and select the skill ZIP file.

If skills or Add isn't visible at step 2, search Settings for "Code execution" and make sure it is on. On a Team or Enterprise plan, contact your team admin about it.